On launch-prep afternoon, a wedding-venue inquiry responder sends a trial prompt to a Claude model on Amazon Bedrock and gets an error complaining about how data is kept. The account was switched to store-nothing behavior an hour ago.

The error is a `ValidationException` about the retention mode. It can appear while setting up zero data retention (ZDR) for end customers, when testing a model that the `bedrock-mantle` allowed-modes check didn't find, after the mode became `none`. The response has two parts: set the earlier mode again, and contact the Anthropic account team.

Restoring requires knowing the old value, so it is noted before any change. On `bedrock-runtime`, this shows the current mode:

```bash
aws bedrock get-account-data-retention --region us-east-1
```

Had Amazon Bedrock answered the test request, the account could use that model with ZDR.